**Handover Notes for a New Claude Team Plan Owner**

You are taking over billing for our Claude Team plan, which we bought directly on the web. Five points are worth knowing before your first invoice.

1. **Invoices arrive by email.** Every charge triggers an automatic email to our billing address or addresses, with the subject "Your receipt from Anthropic," which is also the phrase to search for when you need an old one. To be added as a recipient, or to replace the billing email address, contact Anthropic's Support team.

2. **The payment method supplies the name and address.** An invoice prints the details the payment method had on the day of issue. As an owner, you can put another name on invoices by checking "Use a different name on invoices" while adding or updating the payment method in Organization settings > Billing.

3. **Premium upgrades are billed on the spot.** Moving a seat from Standard to Premium partway through a billing cycle produces an invoice immediately. It charges the price difference, prorated for the remainder of the cycle.

4. **"Applied balance" is credit we already had.** It originates in a credit note, which documents a partial refund, or in an overpayment on a previous invoice, and it goes toward our next invoices automatically. Don't record it as a fresh charge or as a discount; it paid part or all of that invoice.

5. **Monthly API credits are in the Claude Console.** Open our linked Console organization and go to Settings > Billing for each credit's amount and expiry date. That usage is never billed to our Claude plan.